Reading about the wrong offering is an easy mistake for a Claude Code user on pay-as-you-go API keys. If those keys come from a Commercial organization, zero data retention (ZDR) for that usage comes from the organization's Legacy ZDR arrangement for the Claude API. A page titled around Claude Code and ZDR, `https://code.claude.com/docs/en/zero-data-retention`, might look relevant, but it applies only to Claude Enterprise organizations and leaves the Claude API's Legacy ZDR arrangement undescribed.